`/mcp` is the Claude Code command that two messages in version 2.1.273 send the user to. The first was new in that release: a notification that appears when an MCP server disconnects mid-session and automatic reconnection gives up. The second was an improved error, shown when an MCP server's sign-in expires mid-session, which was changed to say how to re-authenticate and names `/mcp` as the way to do it.